Team isolation with Claude Platform workspaces rests on workspace roles and API keys. Typical arrangements give an engineering team developer access, a data science team its own API keys, and a support team limited access for customer tools. Both roles and keys work differently on Claude Platform on AWS and on Claude Models on Google Cloud (Anthropic managed), so organizations on those platforms should learn how access works there before planning workspaces.